**The Anatomy of a Claude Skill**

Anthropic's "Complete Guide to Building Skills for Claude" defines a skill as a folder. Only one item in that folder is required: a file named SKILL.md, which holds instructions written in Markdown with YAML frontmatter. Three subfolders may sit beside it, and all three are optional:

- `scripts/` holds executable code, such as Python or Bash.
- `references/` holds documentation that is loaded as needed.
- `assets/` holds templates, fonts and icons used in output.

A folder with nothing but SKILL.md therefore meets the definition, and the three subfolders add code, documentation and output materials for skills that call for them.

The Fundamentals chapter of the guide names three core design principles for skills: progressive disclosure, composability and portability. Composability concerns how a skill works alongside other skills, and portability concerns how it works across Claude.ai, Claude Code and the API. Progressive disclosure is the principle most closely tied to the folder's layout. It is a three-level system made up of the YAML frontmatter, the body of SKILL.md and the linked files bundled in the skill directory. The frontmatter is always loaded, while the body and the linked files come into play only when they are relevant or needed. According to the guide, this arrangement minimizes token usage while maintaining specialized expertise, since a skill's full contents do not all have to be in context at once.